During code review on a recipe-sharing app, a teammate points at the request that labels user comments and asks a simple question: the call sends a comment plus a description of the expected fields, so which of those does the platform keep afterward?

That request uses structured outputs, the Claude Platform feature that makes Claude's response follow a JSON schema. Its eligibility for zero data retention (ZDR) is qualified, meaning that it comes with conditions. Prompts are not stored, and neither are Claude's outputs. The one item that is cached is the JSON schema, which stays for up to 24 hours since it was last used. Restrictions also apply to Covered Models.

For the recipe app, the comments and the labels that Claude returns fall on the not-stored side, subject to those Covered Models restrictions, while the schema that names fields such as category and sentiment is the cached part.